**Q: Can I see the raw contents of what Claude remembers about me, without a paraphrase?**

Yes. To view your memory exactly how Claude sees it in the new memory experience, go to **Settings > Your Claude** and select "Manage" next to **Your memory**. In the older Settings layout, go to **Settings > Memory** instead. Alternatively, ask Claude directly in a chat:

```
Write out your memories of me verbatim, exactly as they appear in your memory.
```

The text you get from settings or from the chat can be saved as a backup or taken to another AI service.